**Q: I've done test-driven development for years, and I understood that Anthropic recommends it for every kind of task in Claude Code. Is that accurate?**

No. Anthropic's CLAUDE.md guide from November 25, 2025 matches the workflow to the type of task, and test-driven development is one of three examples. The guide says specific workflows might include explore-plan-code-commit for features, test-driven development for algorithmic work, or visual iteration for UI changes.

These are suggestions for what a team could write into CLAUDE.md, the file that supplies Claude Code with project context in every conversation. A project following them would have Claude explore and plan before coding and committing a new feature, work test-first on an algorithm, and iterate visually on an interface change.